A backend engineer named Tomás has a TypeScript class, `MyStore`, that writes Claude Agent SDK transcripts to a key-value store so that any replica of his service can pick up a conversation. He would like CI to fail when a change breaks how transcripts are saved or read back.

`MyStore` is a `SessionStore` adapter, and the TypeScript Agent SDK provides a conformance suite for adapters, available from Agent SDK v0.3.345. Tomás imports `runSessionStoreConformance` from the `@anthropic-ai/claude-agent-sdk/testing` entry point and calls it inside a test file:

```typescript
import { runSessionStoreConformance } from "@anthropic-ai/claude-agent-sdk/testing";

// `test` is imported from your test runner; MyStore is your adapter.
runSessionStoreConformance(() => new MyStore(), { test });
```

The first argument is a function that returns an empty store. The `test` function is not supplied by the SDK; it belongs to whichever test runner the project uses. On an SDK older than v0.3.345, Tomás has to upgrade first.